**Briefing: high school ELA lessons in `k12-lesson-plan-creation`**

**Scope.** This skill, published in Anthropic's `anthropics/k12-teacher-skills` repository, treats grades 9–12 English language arts (ELA) under the heading "Rhetorical Sophistication and Sustained Argument". The typical arc has six phases and is scaled to the request: Launch, Close Reading, Academic Discussion, Craft & Language, Writing Task and Formative Check.

**Opening and closing.** The Launch poses a precise, genuinely arguable question, and students write on it independently with no discussion yet. In the Formative Check they assess that opening argument themselves and decide what evidence they would add or revise.

**The middle phases.** Close Reading means annotating for a specific analytical lens, and a short passage gets multiple reads with different purposes. Academic Discussion runs student-to-student while the teacher probes and does not direct; a Socratic Seminar refers to specific passages by line. Craft & Language is limited to one precision craft move, whose effect and intent students analyze. The Writing Task is a sustained analytical or argumentative response built from an arguable claim, textual evidence and analysis, with a counterclaim when it is an argument.

**Fixed requirements.** The skill lists these as non-negotiable for the band:

- Students analyze how and why, not just what, meaning the effect on a specific audience in a specific rhetorical context.
- Texts are used in full and at full difficulty. Excerpting around hard passages, substituting summaries for originals and pre-explaining are all ruled out.
- A counterclaim is required by grade 11, and rhetorical analysis attends to audience, purpose and context.